Changes across 300+ operations spanning the WorkOS platform can be requested from Claude in plain language. Inspection tasks work the same way: reviewing roles and permissions, examining how Directory Sync (SCIM) is set up, checking a single sign-on (SSO) connection, auditing the memberships a particular user holds, or finding an organization. These requests go through the official WorkOS connector listed in the Claude marketplace.